**Queueing a user message until a better moment**

Claude is busy calling other tools, a slow job runs in the background, and the user sends a message that isn't urgent. Keep the message for now. Send it once Claude ends its turn or makes a response that calls only `wait`. Sent earlier, it often produces a reply that never gets to your application, because there's no wait answer to carry the text Anthropic recommends for prompting a reply. This timing concern is part of async tools on the Claude API, with a model that supports them.